A small design studio's owner has watched online tools get bought and change hands. Choosing where years of meeting notes will live, he asks what happens to them if the company behind the tool disappears.

The Claude marketplace listing for Minutes Conversation Memory makes an argument for local ownership. It says: "When a cloud memory tool gets acquired or subpoenaed, your recordings aren't theirs to hand over." The reasoning is that Minutes keeps recordings on the user's own machine, so such a vendor does not hold them.

On longevity, the listing claims: "No vendor to outlive — ten years from now, `grep` still works on your corpus." Minutes writes plain markdown to `~/meetings/`, and `grep` is an ordinary text-search command, so by the listing's argument the owner can search those files without depending on any vendor.